"Which of these log lines come from Anthropic?" a developer at a pottery-studio booking site wondered while reading the web server's access log. The site's mobile app, its backend and Claude all post traces to the same URL, and she had been guessing from timestamps.

A header settles it. With OpenTelemetry export, the Claude API sends spans (records of the model requests and tool uses that it runs) to a destination, the OTLP endpoint that an organization admin registers. Every one of those delivery requests carries this header:

```
User-Agent: Claude-Platform
```

Filter the access log on that value to see only the Claude API's deliveries, along with the status codes that the server returned for them. Inside the observability platform, the spans themselves are found with a different filter, `service.name` = `claude-platform`.